**Paying through AWS without waiting for new models**

Marta leads platform engineering at a freight company where software is bought through AWS Marketplace and access is granted through IAM roles. Her developers want Claude Code, and they also want new Claude models when Anthropic releases them.

Claude Platform on AWS fits both needs. It is the Claude API operated by Anthropic, combined with AWS authentication, IAM access control, and AWS Marketplace billing. Requests reach Anthropic's API directly, so the team can use the same models and API features as the Claude API, on the same release schedule.

Marta subscribes through AWS Marketplace, sets up a workspace, and has each developer point Claude Code at it with `CLAUDE_CODE_USE_ANTHROPIC_AWS=1`, the workspace ID, and an AWS region. She also warns the team that some Claude Code features are unavailable or work differently on Claude Platform on AWS.